**Onboarding conversation: automating a GitHub plugin marketplace**

Two engineers at a Claude Enterprise organization discussed what their pipeline could do with the Plugins API and an Enterprise Admin API key.

**New hire:** Can the pipeline create the marketplace and attach our repository?

**Lead:** No. Creating a marketplace, connecting it to a repository and deleting it are done in claude.ai. The API reads marketplaces and sets the default installation setting on an organization marketplace.

**New hire:** I put `engineering-tools` in the path as the `marketplace_id` and got `400`.

**Lead:** That is the `name`, which is fixed for the marketplace's lifetime, but the path needs the `id`, such as `marketplace_01VbNcMxZaSdFgHjKlQwErTy`. Anything missing the `marketplace_` prefix returns `400`. A prefixed ID returns `404` if it does not resolve or belongs to another organization.

**New hire:** How do I recognize ours in the results?

**Lead:** The object's `type` is `plugin_marketplace`. Its `owner` is shaped like a plugin's owner, `{"type": "organization"}` for us. Its `source` is `github`, and the other possible values are `manual`, `gitlab` and `public_git`.

**New hire:** After a merge, what tells me the sync worked?

**Lead:** `sync_status`, the outcome of the most recent synchronization. Handle `success`, `in_progress`, `failed_content`, `failed_transient`, `failed_auth` and `failed_limits`. Handle `null` as well, which lasts until the first attempt. A `manual` marketplace never gets one.

**New hire:** Then I can publish `last_sync_read_sha` as the commit our members are running.

**Lead:** Label it as the commit the last synchronization read. The served versions may have come from a different commit. It is also `null` when a marketplace is not synchronized.

**New hire:** Will this work in our Claude Console organization?

**Lead:** It will not. The API is Enterprise only, and organizations with HIPAA readiness enabled are excluded too.